The README for Contract Reasoning, a skill in Anthropic's Claude for Healthcare plugin, says to run it locally and not in a remote container. Remote environments such as Claude Cowork's cloud sessions and containerized runners wipe their filesystems between sessions, so the entire corpus gets re-parsed from scratch each session. Their small CPU allocations also stretch OCR of scanned documents from minutes to hours. On the user's own machine, the corpus is parsed once and cached by content, and later questions start instantly.